**Q: Exact colors and prefixes for diff lines in the playground diff review template?**

The diff review template of the playground skill (playground plugin, anthropics/claude-plugins-official) styles four line types:

- `context` has a transparent background, default text color and a space prefix.
- `addition` has a green tint (#dafbe1 light, rgba(46,160,67,0.15) dark), green text (#1a7f37 light, #7ee787 dark) and a `+` prefix.
- `deletion` has a red tint (#ffebe9 light, rgba(248,81,73,0.15) dark), red text (#cf222e light, #f85149 dark) and a `-` prefix.
- `hunk-header` has a blue tint (#ddf4ff light), blue text (#0969da light) and an `@@` prefix.

The styling table gives only light-mode values for `hunk-header`, whereas `addition` and `deletion` each have light and dark values.